**Q: One of our developers says a few Code sessions never arrived in Claude Enterprise, yet `gaps` in her Claude Desktop status file is empty. I thought it listed everything left behind?**

It doesn't. The `gaps` field in `history-import-status.json`, written by Claude Desktop 4.16336.0 and later, names migration steps that found something and couldn't bring all of it over. Two kinds of work never show up there.

The first is Code sessions that Claude doesn't offer to migrate. That covers, for example, sessions in untrusted folders and sessions on an SSH host whose matching folder on this computer isn't trusted. The second is chats that a user starts with your cloud provider after the migration. For your developer, check whether Claude Code on her computer trusts the folders those sessions used.